**Placing streamed text in the right bubble**

Aisha's tutoring app streams answers through the TypeScript Agent SDK. It currently buffers all text until the turn's result reveals which student question was answered, so the screen stays blank meanwhile.

She can bind the reply earlier. From Agent SDK v0.3.246, Claude Code sets `user_message_uuid`, the echoed `uuid` of the message being answered, on the turn's first reply. That means the first assistant message and, when `includePartialMessages` is on, also the first stream event whose `event.type` isn't `ping`. Provided each question is sent with a `uuid`, Aisha reads the field from that frame and directs the text to the matching bubble before the result arrives.

Versions before v0.3.269 behave differently with `includePartialMessages`: Claude Code set the field only on that first stream event, or on the first assistant message when the turn streamed nothing.